**Worked example: a refused update to a Claude Tag domain entry**

An administrator at a Claude Enterprise organization uses the Claude Tag API, which is in beta, to edit a domain entry in a Bundle. Domain entries are rules that allow or block requests to hosts. Entry A blocks two hosts, and she wants to narrow it so that it blocks only one.

The update fails with status `409` and `domain_already_exists`. The `error.details.domain_id` field names entry B, which already blocks that single host with the same `match` and `action` that she requested.

Her first question is what state entry A is in. A refused update changes nothing about its behavior, so A still blocks both hosts. Since B covers exactly what she wanted A to become, B replaces it, and the correct step is to delete A.

Suppose the delete then returns status `400` with `domain_read_only` and the message "the Bundle Domain is read-only". The API won't update or delete such an entry, so she removes it in claude.ai. Had it been missing from claude.ai, she would have asked her Anthropic account team.

Afterward she has two ways to inspect the configuration:

- Reading what applies in a channel through the API shows each setting along with where it comes from.
- The Claude Tag Activity Feed events show which settings a change touched.

The first describes the channel's present configuration, and the second helps her trace what was modified along the way.